**`customer-key-setup.md`: two substitutions for the reader**

`customer-key-setup.md` is the file that a platform on Claude Platform sends to an Enterprise Frontier Safeguards (EFS) customer who will create their own key. It points the customer to the customer-managed encryption key (CMEK) guide for their cloud and redirects two things in that guide. Each request for an Anthropic organization ID is answered with the platform's ID printed in the file, even when the customer's company has an organization of its own. Each instruction to contact Anthropic becomes an instruction to contact the platform company that sent the file.